# How to write the JavaScript side of a shader backdrop mod in Claude Code

This procedure builds `hooks/register.js` for a Claude Code mod named `glow`, which animates the backdrop of the Desktop app's Code tab. Check first that the Code tab runs Claude Code v2.1.326 or later, which the `Shader` element requires. It assumes a shader file (GPU code that colors each pixel) at `hooks/glow.ts` that declares `const { warm } = values({ warm: [0, 1] })`.

1. Set the theme in `session.start`. The `scene` is a name you pick.
2. In the `Backdrop` render hook, return `next(e)` unless both the plugin and the scene are yours, because the hook runs for every mod's backdrop.
3. Return a `Shader` around one `Svg`. Write `module` as a string literal, relative to this file.
4. Handle `ui.pointer`, change your state, and call `$.ui.invalidate('ui.render')` so the shader gets the new numbers.

```javascript
const STILL =
  '<svg xmlns="http://www.w3.org/2000/svg"' +
  ' viewBox="0 0 1 1" preserveAspectRatio="none">' +
  '<rect width="1" height="1" fill="#1a3a9c"/>' +
  '</svg>'

let warm = 0

export function register(on) {
  on('session.start', async ($, e, next) => {
    await $.theme.set({ backdrop: { scene: 'glow' }, overrideColorScheme: 'dark' })
    return next(e)
  })

  on('ui.render', { component: 'Backdrop' }, async ($, e, next) => {
    if (e.props.plugin !== $.plugin.name || e.props.scene !== 'glow') return next(e)
    const { Shader, Svg } = $.ui.resolve(e)
    return Shader({
      module: './glow.ts',
      values: { warm },
      children: [Svg({ source: STILL, alt: 'A dark blue background' })],
    })
  })

  on('ui.pointer', async ($, e, next) => {
    warm = 1 - warm
    $.ui.invalidate('ui.render')
    return next(e)
  })
}
```

The app draws the shader's result over the `Svg`. The `values` prop can set up to eight numbers, each declared with its range in the shader file. The click handler fires only when your mod has set the theme and the user clicks backdrop that the app doesn't cover. At most two clicks a second get through; the app drops the others.